**Bracket jumps, rendered math and tracing help in Claude Code 2.1.301**

Sofia is a physicist who writes simulation code. She edits with vim keys and misses jumping between paired brackets, she reads formulas in Claude's replies in VS Code, and she wants tracing for a small API service.

Claude Code 2.1.301 added something for each. Vim mode gained the `%` motion, which jumps to the matching bracket, alone or with d/c/y.

In VS Code, Claude's responses render LaTeX math. The supported forms include `$$` and multi-line `\[ … \]` blocks, plus inline `$…$` and `\(…\)` math.

For her service, the `claude-api` skill gained OpenTelemetry tracing guidance, including how to set up trace destinations with the `ant` CLI. The math rendering is listed as a VS Code addition, which is where Sofia reads her formulas.